**Q: My understanding is that `/chronology` in the litigation-legal plugin goes to the document stores I configured first and only looks at files I point it to afterwards. Correct?**

The order runs the other way. Anthropic's litigation-legal chronology skill, in the claude-for-legal repository, identifies sources in a fixed sequence: first the paths you provided in the current session, then the default matter folder, and last the sources declared in the plugin's `CLAUDE.md`. From each source it can read, Claude is told to extract dated events. Any source it cannot reach is noted under Gaps. When the same event turns up in several places, the duplicates are merged into one entry, and that entry keeps a list of the sources behind it.